**Errors that don't stop a browser run**

Most exceptions from a driver leave the run alive in the browser toolset (beta, Anthropic Python and TypeScript SDKs); `ToolsetUsageError` is the one that stops it. An ordinary exception is shown to Claude as an error result with a prefix: Python produces `ClassName: message`, while TypeScript produces `Error: message`. To have Claude read just the message as the error result, raise (or in TypeScript, throw) a `ToolError`.